Two services written in different languages may take turns sending the same Claude API conversation. One writes a number as `1` and the other as `1.0`; one orders JSON keys differently; one sends a message's content as a plain string while the other wraps the identical text in one text block. None of these three variations invalidates thinking blocks from earlier turns. Preserved thinking's prefix check, the comparison of the conversation that precedes a replayed thinking block, treats each pair as the same.